**Struggling with long-lived streams over HTTP in MCP**

*Keeping an SSE connection open in my setup has been a headache, and I only need it to hear about tool changes. Did anyone think about this?*

Yes, that difficulty is one of the stated motivations for SEP-2549, the Model Context Protocol (MCP) proposal created 2026-04-09. It points out that on HTTP-based transports, notifications depend on long-lived SSE streams, and that plenty of clients and servers find those hard to support. The proposal's goal is to turn SSE streams into an optional optimization, with protocol functionality available even without them. Its tool for that is a TTL (time-to-live) on results, which reduces a client's reliance on server-push notifications. Current requirements live in the MCP specification.